**Q: Our parent proxy's bearer token expires. Can I swap it while srt-proxy is running?**

Yes. `srt-proxy`, the standalone proxy in Anthropic Sandbox Runtime, reads the token from the file named by `--parent-proxy-token-file` for each tunnel, so a new token gets picked up. It is sent only to the parent, as `Proxy-Authorization: Bearer`. Renew it by writing a new file and renaming that over the old one, because a request that reads a half-written file fails. The file can't be a pipe. If the file is bad at start, the proxy prints a warning on stderr, and requests fail with a 502 until the file holds a token.